**Q: Which setting limits how many times Claude Code calls the advisor? I also want to force one call before a big migration step.**

Claude Code has no setting for either. You can't configure a cap on advisor calls, and you can't configure a forced call. The advisor, a second model that Claude consults mid-task, is steered through your prompt instead. Ask for a consultation the way you would request any other tool:

```
consult the advisor before you continue
```

To change the overall frequency, state in your instructions that Claude should consult the advisor more often or less often during the task. Claude still controls the timing of calls. The advisor is deprecated and turns off in January 2027, and Anthropic recommends choosing a single strong model with `/model` instead.